**`fireReason` on task-notification origins**

`fireReason` is an optional field on the task-notification `SDKMessageOrigin`, added in version 0.3.280 of the Claude Agent SDK for TypeScript. It comes with a condition for local hosts: a scheduled-task fire that a local host declares is honored only in a process that the host started with this environment variable.

```sh
CLAUDE_CODE_HOST_SCHEDULED_RUN=1
```